**The risk and mechanics of a long-lived MCP client credential**

An attacker holding a leaked long-lived credential can silently authenticate as a Model Context Protocol (MCP) client application until that credential is rotated, because it grants access with no user interaction. The credential in question is the `client_secret`. A client sends it with its `client_id` directly to the authorization server's token endpoint in a `POST /token` request, along with these parameters:

```
grant_type=client_credentials
resource=<MCP server URI>
```

The response holds an `access_token` for use as a Bearer token. This is the client secret format of MCP's OAuth Client Credentials extension.